An audio-plugin company writes its desktop software in Rust and wants an in-app helper where Claude searches the synthesizer manuals. A colleague on the web team mentioned an SDK helper that runs tools automatically and lets her adjust their output, so the Rust developer goes looking for the equivalent.

There is none to find: the Rust SDK doesn't have a tool runner. That helper, in beta, is available in the Python, TypeScript, C#, Go, Java, PHP and Ruby SDKs. In Rust, use the manual tool-use loop instead.

The application therefore does the jobs a runner would otherwise take on. It runs each tool when Claude calls it, handles the request/response cycle and keeps the conversation state. Changes to tool results happen in that loop as well, whether transforming the manual excerpts or adding `cache_control` so that prompt caching can reuse large results on subsequent API calls.